A freelance web developer set up a chime for when a Claude Code helper agent finishes. It now rings at odd moments, such as after he asks a quick side question, although Claude delegated nothing. His log shows a blank agent name for those events.

The chime hangs on the `SubagentStop` hook, which also fires when one of Claude Code's internal agents finishes. Claude Code runs such agents for some of its own features, including prompt suggestions and `/btw` side questions.

For these events, `agent_type` holds the agent name that the session itself runs as, such as one set with `--agent` or the `agent` setting. When the session runs without one, as his does, `agent_type` is an empty string. He can have the script skip empty values, or set a matcher that names agent types such as `Explore`, since such a matcher doesn't match an empty `agent_type`.